A hobbyist named Wen found a small recipe-database server through a forum post and wants Claude to reach it. On her Pro plan she runs `claude mcp add --web` in Claude Code with a name and the `https://` address. Claude.ai then shows her a form to fill in.

The form appears because Claude Code didn't match the address to a verified listing in the Anthropic Directory. In that case there are two steps on claude.ai: add the connector (a remote MCP server on her account), then connect it. Before adding, Wen should read over the name and address on the form and be sure she trusts the server.

On Pro, Max, or Ultra the command needs a claude.ai login and v2.1.330 or later. Team and Enterprise plans need v2.1.332 or later, and there the command stops for an address that is neither an organization connector nor a verified listing.